# Side by side: C# and Java clients for a gateway that wants `X-Api-Key`

Two teams share a gateway in front of the Claude API, one on the Anthropic C# SDK v13 and one on the Java SDK release for API version `2026-10-21`. In these releases the regular key setting produces `Authorization: Bearer <key>`, the header that C#'s `AuthToken` and Java's `authToken` already use. Both languages restore the old header by setting it directly, the approach also taken by TypeScript and Go, whereas Python, PHP and Ruby rewrite the outgoing request.

**Which settings moved.** In C#: `ApiKey` on `AnthropicClient` and `ClientOptions`, plus `ANTHROPIC_API_KEY`. In Java: `apiKey` on the `AnthropicOkHttpClient`, `AnthropicOkHttpClientAsync` and `AnthropicBackend` builders, `ANTHROPIC_API_KEY`, and the `anthropic.apiKey` system property. (The Go counterpart is `option.WithAPIKey`.)

**C#.**

```csharp
AnthropicClient client = new(
    new ClientOptions
    {
        ApiKey = null,
        AuthToken = null,
        ExtraHeaders = new Dictionary<string, string> { ["X-Api-Key"] = apiKey },
    }
);
```

`ExtraHeaders` carries the key. Assigning `null` to `ApiKey` and `AuthToken` prevents whatever is found in `ANTHROPIC_API_KEY` or `ANTHROPIC_AUTH_TOKEN` from being sent as a second credential.

**Java.**

```java
AnthropicClient client = AnthropicOkHttpClient.builder()
    .putHeader("X-Api-Key", apiKey)
    .build();
```

The builder has no `apiKey` call, since that method would send a bearer token. `putHeader` takes its place.

| | C# v13 | Java |
|---|---|---|
| Sets `X-Api-Key` with | `ExtraHeaders` | `putHeader` |
| Handles the key option by | `ApiKey = null`, `AuthToken = null` | not calling `apiKey` |
| Existing bearer option | `AuthToken` | `authToken` |